**Copying a listed base ID straight into a request**

Boto3's `list_foundation_models(byProvider="anthropic")` call returns base model IDs, such as `anthropic.claude-opus-5` for Claude Opus 5. Pasting that value unchanged into an Amazon Bedrock `bedrock-runtime` request fails in most AWS regions, since it lacks a prefix. Bedrock responds with HTTP 400 and reports that invoking the model ID "with on-demand throughput isn’t supported." What Bedrock wants is an inference profile containing the model. Add a supported prefix and a period, which yields `global.anthropic.claude-opus-5`, or pass that profile's ARN, and retry.